Starting from an existing model of a different part is one route the claude-for-manufacturing plugin offers for estimating from a drawing. That earlier model gets opened and changed to match the drawing, and the outcome goes into a new document while the original is never overwritten. If the earlier model cannot be had, the line drops to C2, the drawing-based path, and the geometry estimate notes it; a new revision of the same part is also C2. With origin `adapted_from_prior`, this route is geometry path B.